# How to check a Claude Enterprise MCP tunnel's connection on Helm

These steps confirm that the tunnel client of an MCP tunnel in Claude Enterprise authenticated with Anthropic. For a research preview tunnel, they require release 3.0.0 or later. Helm commands assume `values.yaml` and the install name `mcp-tunnel`, so substitute your own install name if it differs. Installs managed with Argo CD or `kubectl apply` (including Kustomize) use the Helm instructions wherever the tool has none of its own.

**1. List the pods and search the log.**

```bash
kubectl -n mcp-tunnel get pods -l app.kubernetes.io/component=gateway
kubectl -n mcp-tunnel logs -l app.kubernetes.io/component=gateway -c tunnel-client --prefix --tail=-1 |
  grep -E "relay authenticated|at capacity"
```

**2. Compare the output with a healthy result.** Every pod reads `2/2` in the `READY` column. The `relay authenticated` lines, which mean that Anthropic accepted the connect token, list your route names. Nothing says `at capacity`.

**3. Act on any difference.**

- An empty result during the first seconds calls for a second run of the search.
- If `relay authenticated` still hasn't appeared after that, use the troubleshooting case "The tunnel client never connects."
- When one of your route names is absent from the lines, add that route.
- For an `at capacity` line, use "The tunnel is at capacity." The exception is an older line from a pod that shows `2/2`.
- A pod that remains below `2/2` belongs to "A rollout doesn't finish."

On a Docker Compose install, the equivalent search is a single command, run in the deployment directory:

```bash
docker compose logs tunnel-client | grep -E "relay authenticated|at capacity"
```